The decision tree in the Zoom plugin's Meeting SDK Linux runbook, from Anthropic's knowledge-work-plugins repository, has a branch for a UI that loads but cannot join the meeting. It states: "UI loads but cannot join -> wrong role/ZAK/password field or invalid meeting data." The ZAK is the credential that the runbook lists for host start flows, so the fields to inspect are role, ZAK and password, along with the meeting data itself.